Parking garage signs get their text through an agent, and the developer writing the client isn't sure what goes first inside the parentheses when talking to a conversation or listening to it.

For Claude Managed Agents (beta, header `managed-agents-2026-04-01`), both event calls in the Python SDK begin with the session ID as the first positional argument. A session ID starts with `sesn_`, which tells it apart from an agent ID, which starts with `agent_`.

```python
session_id = "sesn_..."

with client.beta.sessions.events.stream(session_id) as stream:
    client.beta.sessions.events.send(
        session_id,
        events=[{"type": "user.message",
                 "content": [{"type": "text", "text": "Update the level 2 sign."}]}],
    )
```

`client.beta.sessions.events.stream` opens the session's event stream for reading. `client.beta.sessions.events.send` takes one more argument, `events=[...]`, a list of the event objects to deliver. Replace `sesn_...` with the real session's ID before running.